Claude Mythos Preview supports programmatic tool calling, in which the model calls your tools from code in a code execution container, on the Claude API only. It is used there through the Messages API. The model is not listed for this feature on Claude Platform on AWS, Claude Models on Google Cloud (Anthropic managed), or Microsoft Foundry (hosted on Anthropic).